**Which memory scope to pick by default for a Claude Code subagent**

When you want the knowledge that a Claude Code subagent builds up to be shareable via version control, and you have no reason to choose otherwise, set its `memory` frontmatter field to `project`. That shareability is the reason `project` is the recommended default. The other two scopes serve different needs: `user` remembers learnings across all projects, and `local` holds project-specific knowledge that shouldn't be checked in. None of the scopes take effect if auto memory has been switched off.

```yaml
memory: project
```